While debugging a dependency-update bot, a developer asks the agent to print its token and sees a string that isn't the token she stored. She suspects that the secret was saved incorrectly.

```bash
printenv GITHUB_TOKEN
```

On self-hosted Claude Managed Agents with the egress gateway on, output that begins with `cma_ph_` is the expected result. `GITHUB_TOKEN` here is an environment variable credential, and the sandbox receives only a placeholder for it. The real token is added later by the gateway, `cma-egress`, the proxy between sandboxes and the internet.

The swap happens when a command sends the placeholder in a request header to a host that the credential lists, such as `api.github.com`. Her bot's scripts can therefore use `$GITHUB_TOKEN` in the `Authorization` header, the only header swapped by default. The gateway won't fill it into a URL or a body.